Opting in to remote MCP server tools looks different from one Claude SDK language to another. In Python, the call is `client.beta.messages.create(...)`, in the beta namespace, and the opt-in is a string in a list: `betas=["mcp-client-2025-11-20"]`. In Go, the same opt-in is a typed constant, `anthropic.AnthropicBetaMCPClient2025_11_20`; Go code that still uses the older constant ending in `2025_04_04` relies on a deprecated one. Both forms set the flag that the MCP connector (beta) requires, `mcp-client-2025-11-20`.